**Q: I'm new to Anthropic's Claude for Financial Advisors plugin. When I run the alts-brief skill, where does it actually get my client's private fund positions? We use a couple of different platforms.**

A: Step 1 of the alts-brief skill builds the client's alternative-investments book from three platforms: iCapital, Addepar and CAIS. The skill does not pick one of them. It sends a read (a request to pull data through that platform's connector) to every one, and each platform that returns data is used in the brief. The reason is that alternatives can come from any of these platforms, and some households hold funds on more than one. The plugin is published in the GitHub repository anthropics/claude-for-financial-advisors.